**What is `files-api-2025-04-14` in our Java code?**

*I inherited a Java project that calls the Claude API, and the string `files-api-2025-04-14` shows up wherever it handles uploads. Should I keep it?*

That string is a beta header. Older code sent it while the Claude Files API, the feature for uploading files and referencing them by ID, was in beta. The API is now out of beta, so current Java code should move off that header. Call `client.files()` in the Anthropic Java SDK and send no beta header at all. Before you migrate, confirm that the project uses Java SDK 2.56.0 or later, since the header-free `client.files()` route requires it.